Running the unchanged production setup of an insurance-claim summarizer twice gave its maintainer two noticeably different eval scores. He suspects a bug in the harness.

Sampling noise can explain it. A single eval pass on Claude can move several points on sampling alone; one recorded small-set example swung about 8 points, ±6 across repeats. That spread is the noise bar, and it is measured before the walk across Claude models and effort levels begins.

There are two ways to get the number: repeat runs of the incumbent configuration (the one currently in place), or pass@k over results files that already exist. The maintainer's two runs are a start on the first. Once measured, the noise bar gives a number to the floor margin, meaning how far a score clears the quality floor, and to the promotion rule that decides when a candidate replaces the incumbent.